**Q: My system prompt tells the agent to narrate as it works, yet status updates go missing during long scripts. How do I get one when I need it?**

Ask for it at that moment. In a Claude Managed Agents session with async tools (beta, header `managed-agents-2026-04-01`), text that the agent writes in the same response as a script or a wait might have no `agent.message` event, so narration written there might never reach you.

While scripts are open, send a `user.message` that requests a report, such as "Give me a status report on the migration so far." This makes a report more likely without guaranteeing one, and the reply might not come until a script gives output.